**What's usable in an encrypted code execution result?**

*Saw `"encrypted_code_execution_result"` as a content type in Go. Do I just throw the whole block away?*

Keep it, and skip only stdout. When a `CodeExecutionToolResultBlock` in the Anthropic Go SDK has `b.Content.Type` set to `"encrypted_code_execution_result"`, there is no readable stdout. Three things remain available: the exit code in `b.Content.ReturnCode`, the error stream in `b.Content.Stderr`, and any files Claude generated, listed in `b.Content.Content`.

```go
case anthropic.CodeExecutionToolResultBlock:
    if b.Content.Type == "encrypted_code_execution_result" { // no readable stdout
        fmt.Println("encrypted output, exit:", b.Content.ReturnCode, "stderr:", b.Content.Stderr)
    }
    for _, output := range b.Content.Content {
        fileIDs = append(fileIDs, output.FileID)
    }
```

Treat this type as separate from the failure case, which reports through `b.Content.ErrorCode`. The collected ids download with `client.Files.Download` like any others.